# Worked example: a schedule panel for a TypeScript Agent SDK app

Suppose an app built on the Claude Agent SDK for TypeScript needs a panel that labels each scheduled job as saved or session-only and shows when it runs next. The data comes from the `CronList` tool, which returns durable jobs from `.claude/scheduled_tasks.json` along with the current session's session-only jobs.

```typescript
type CronListOutput = {
  jobs: {
    id: string;
    cron: string;
    humanSchedule: string;
    prompt: string;
    recurring?: boolean;
    durable?: boolean;
    nextFireAt?: number;
  }[];
};

function rows(out: CronListOutput): string[] {
  return out.jobs.map((job) => {
    const scope = job.durable === false ? "session-only" : "saved";
    const next = job.nextFireAt !== undefined
      ? new Date(job.nextFireAt).toISOString()
      : job.humanSchedule;
    return `${job.id} [${scope}] ${next}`;
  });
}
```

The strict test `job.durable === false` matters. Jobs read from disk have no `durable` field in this listing, so `!job.durable` would label every saved job as session-only. The `CronCreate` tool reports the flag differently: alongside `id`, `humanSchedule` and `recurring`, its optional `durable` is true for a job persisted to that file and false for a session-only job.

The code passes `nextFireAt` straight to `Date` because the value is in epoch milliseconds and already includes jitter, the offset applied to the scheduled time. No row shows a time before the `CronList` call, since a job whose time passed without a run carries the call's time. The fallback to `humanSchedule` handles releases older than TypeScript Agent SDK v0.3.299 and Claude Code v2.1.299, both of which the field requires.

A wakeup confirmation from the `ScheduleWakeup` tool can reuse the same date formatting, as its `scheduledFor` is also an epoch millisecond timestamp. That output gives the delay used in seconds as `clampedDelaySeconds`, and `wasClamped` records whether the requested delay was clamped.